**Where a retention change takes effect on MDM-managed devices**

Editing an MDM profile does nothing for session retention when a Claude Desktop on third-party (3P) device uses a bootstrap server, since only the server's response counts for these keys. On macOS, a device that takes them from MDM and has a machine profile for the app needs the edit in that machine profile first, followed by clearing the keys from user profiles. Two choices keep idle sessions: the maximum period of `3650` days, or omitting the keys so that sessions last until their user deletes them. The keys are `chatSessionRetentionDays`, `taskSessionRetentionDays`, and `codeSessionRetentionDays`.